A marketing coordinator reaches the concluding lesson of the Claude Academy course "AI Fluency: Framework and Foundations" and opens a blank document, assuming she needs to write a separate reflection to tie everything together. The lesson handles this differently. Its exercise is a conversation: she gets a copy of the AI Fluency Framework from https://ringling.libguides.com/ai/framework, uploads it to Claude, and discusses the course and the framework with it. The framework covers four competencies, the 4Ds: Delegation, Description, Discernment, and Diligence. That discussion also serves as the reflection component of the lesson, giving her the opportunity to consolidate what she learned and connect it to her ongoing development.